**Submitting many prompts in one call from C#**

Each spring a wedding-venue directory refreshes the one-line taglines for all its venues. The current script builds a list of tasks, one Claude call per venue, and awaits them all. The developer would rather hand over the set once and collect the answers afterward.

The Message Batches API fits that goal, since one submission (a batch) carries many requests. In the Anthropic C# SDK, the method is `client.Messages.Batches.Create`. It takes a `BatchCreateParams` object whose `Requests` property holds the individual requests:

```csharp
var batch = await client.Messages.Batches.Create(new BatchCreateParams
{
    Requests =
    [
        new()
        {
            CustomID = "venue-1",
            Params = new()
            {
                Model = "claude-opus-5-6",
                MaxTokens = 1024,
                Messages = [new UserMessageParam { Content = "Write a tagline for a lakeside barn." }],
            },
        },
    ],
});
```

Here `client` is an `AnthropicClient`, and every further venue becomes another entry in `Requests`. The returned `batch` has an `ID` for later status checks.